Some companies can't currently get Enterprise Frontier Safeguards (EFS), a beta feature, for their organization on Claude models on Google Cloud (Google managed). The deciding condition is a Business Associate Agreement (BAA) between the company and Anthropic. A separate restriction covers content: traffic containing protected health information (PHI) is not to be sent under EFS. That second restriction holds even for a company whose cloud provider has signed a BAA with it.